Multiagent orchestration may stand in for Claude API calls that pass work between agents from a `limited` sandbox in Claude Managed Agents (beta), but using it is optional. It fits only when two conditions hold. The agents can run in the session's organization, the one that runs the session, and they can safely share one sandbox, its files and its vault credentials. If either condition fails, pick a different replacement, such as a custom tool that your application runs or calls made from your own machine, CI or servers.